A travel-planning app learns on turn six that the user's flight time has moved, and the model needs that updated context from the operator. The same need arises when an app flips into another mode or injects state that it computes while running. In the Claude API, instructions that arrive late like these are sent as a mid-conversation system message: `{"role": "system", "content": "..."}` appended to `messages[]`. Only text can go in its content, and the app can send it only on a supporting model and platform. Claude Opus 4.8 is one supporting model, and Claude Sonnet 5 is not.